**Telling clients that something was left out**

Amara maintains a server for a clinic-booking product. It caps how far back it will resend appointment changes, and returning clients have no idea that older changes were dropped.

The flag she needs is `truncated: true`, from the Model Context Protocol (MCP) Events extension (SEP-3415, created 2026-10-05, status Final). It tells a client that events were skipped after its cursor, the saved stream position.

Servers MAY apply their own replay ceiling, as Amara's does, and MUST signal it with `truncated: true` when they do. A client can also limit replay by sending `maxAgeMs`, which sets a floor of `now − maxAgeMs`. If that floor advances past the supplied cursor, the server SHOULD set `truncated: true` on the first response: the poll result, `notifications/events/active` for push, or the webhook subscribe response.